Backend engineers at Hiro's company begin each cloud session by typing "change into the API folder first," because their code is one directory inside a monorepo. Hiro runs those sessions on a Claude Code self-hosted runner, part of the self-hosted environments public beta for Team and Enterprise plans.

On Claude Code v2.1.330 or later, he can drop that habit with `--start-dir <owner>/<repo>=<folder>`. Claude starts work in `<folder>` when `<owner>/<repo>` is the session's first repository:

```bash
--start-dir acme/web=services/api
```

The mapping applies on that condition only, so it concerns sessions that list `acme/web` first. Settings, hooks and MCP servers load as they do without the flag. Hiro can repeat the flag for other repositories, or put comma-separated entries in the variable `SELF_HOSTED_RUNNER_START_DIR`. By default, no start folder is set.